The `group` object on a row of Claude's Usage and Cost Analytics API (in beta) lists every dimension, but only those named in `group_by[]` get values; the others are `null`. A request may name at most five dimensions in `group_by[]`. Naming a dimension doesn't guarantee a value on each row. Where the underlying usage has none, the field remains `null`, as happens with `model` on code execution usage.

```text
group_by[]=model&group_by[]=service_tier
```

With this query string, a dimension such as `workspace_id` comes back `null` because it wasn't requested.